The registry-browser skill is the search component of Legal Builder Hub, a Claude marketplace plugin that finds, evaluates and installs community legal skills. It searches the watched registries for community legal skills and shows the matches along with their descriptions. Before install, it offers to show a skill's full SKILL.md file. Phrases that trigger registry-browser include "browse" and "search skills".